**Following a request after you've handed it off**

A product manager named Hyun-woo has a long Slack thread full of customer comments about a new app release. He wants them summarized, and he also wants to see how the work is going without chasing anyone, with the answer landing where his teammates are already talking.

His company uses Claude Tag in Slack, available on Team and Enterprise plans, and Claude has been added to the channel. Hyun-woo tags @Claude on his request in the thread. Claude then does three things, all in that same thread: it posts a checklist, it keeps the checklist updated, and it shares the result. To check progress, Hyun-woo only has to look at the checklist in the thread, and the finished summary appears alongside the conversation that prompted it.